**`WORKSHOP_KEY` and `ADMIN_KEY` compared**

The event server for Agent Battle, a Claude Managed Agents workshop demo in anthropics/cwc-workshops, is protected by two secrets set as environment variables.

| | `WORKSHOP_KEY` | `ADMIN_KEY` |
|---|---|---|
| Status | Recommended | Required |
| Holder | Participants' bots | The facilitator |
| Purpose | POST scores, register with the relay | Access `/admin` and `/api/admin/*` |
| Distribution | In `.env.event` as `LEADERBOARD_KEY` | Kept private |

The two values must be distinct, and they behave differently when missing. An unset `WORKSHOP_KEY` leaves access open. An unset `ADMIN_KEY`, on a server where `WORKSHOP_KEY` is set, causes the server to generate an unguessable ephemeral key. The admin panel then cannot be reached until a key is set explicitly, and the workshop key is never accepted as a fallback. With no keys set at all, as in local development with `cd event && npm install && node server.mjs`, the admin panel at http://localhost:8888/admin is open access. The full API, relay and MCP test suite runs with `node test/smoke.mjs`.

On a Docker host both keys are passed on the command line:

```bash
WORKSHOP_KEY=devkey ADMIN_KEY=$(openssl rand -hex 16) docker compose up -d
```

That setup also needs `PUBLIC_URL` and an HTTPS-terminating front end, for example Caddy, an ALB or a cloudflared named tunnel.

Holding `ADMIN_KEY` gives control of the whole event from `<EVENT_URL>/admin`. The presenter can open the scoring window at GO, outside of which scores do not count, and close it to freeze the board for the prize ceremony. The same panel resets the board between cohorts, downloads a backup before anything risky, restores one when needed and lists connected bots live. No shell access or redeploy is needed during an event.